**Will an unrelated agent update wipe my multiagent settings?**

*I only want to reword the system prompt, and I'd hate to lose the workflow configuration. When is the block actually at risk?*

Your prompt edit is safe. In Claude Managed Agents (beta), `multiagent` is the block on an agent that configures delegation and, with the `multiagent_20261001` type, dynamic workflows. An `agents.update()` that leaves `multiagent` out keeps all of the stored block.

The case to watch is an update that changes the block's type. It replaces the whole block, so send everything you want the new block to contain. A third case sits between those two: sending `multiagent_20261001` to an agent that already has that type merges your changes into the stored block level by level.